**Q: So with Anthropic's financial services agent templates, the agent finishes a pitchbook or the month-end close and sends it out on its own, right?**

No. As Anthropic described the ten financial services agent templates on May 5, 2026, the firm's own people check the output first: "Your team reviews and approves the work before it goes to a client or gets filed." The templates are ready-to-run agents, such as Pitch builder, KYC screener and Month-end closer, and they give a firm a working agent to start from. Review and approval stay with the firm's team, whether the work is headed to a client or is going to be filed.